**Q: After moving from Claude Haiku 4.5 to Claude Sonnet 5.6, the bounding boxes we draw on images are off. No errors anywhere. Where should I look?**

Check the code that rescales the coordinates. If it still assumes the per-image limits of Claude Haiku 4.5, Claude Sonnet 4.6, Claude Sonnet 4.5 or Claude Sonnet 4 (1,568 pixels on the long edge and 1,568 visual tokens), it can produce wrong positions, and nothing raises an error when it does. Claude Sonnet 5.6 has higher limits: 2,576 pixels on the long edge and 4,784 visual tokens. Update the rescaling logic for both points and bounding boxes to use those numbers.